# Get Project Usage in the Claude API: a reference briefing

Get Project Usage is an endpoint in the beta organization analytics part of the Claude API. An endpoint is the pairing of an HTTP method with a path, and this one is called as follows:

```
GET /v1/organizations/analytics/projects
```

**What it returns.** The response reports activity per project, so the figures are broken out by project.

**What period it covers.** The activity belongs to a given day. The day is the unit of time that the endpoint reports on.

**How results are delivered.** Get Project Usage uses cursor-based pagination. Pagination means that a result set is split into pages. In the cursor-based form, a cursor is a marker of position in the results, and a client uses it to continue from where the previous page ended.

**Where it is documented.** Anthropic describes the endpoint on the Claude platform documentation page titled "Projects", at https://platform.claude.com/docs/en/api/beta/organization/analytics/projects. That address places it under the beta, organization and analytics levels of the API reference.

| Property | Value |
|---|---|
| Name | Get Project Usage |
| Method | `GET` |
| Path | `/v1/organizations/analytics/projects` |
| Breakdown | Per project |
| Period | A given day |
| Pagination | Cursor-based |
| Status | Beta |